The briefing guide of the Common Room plugin's weekly-prep-brief skill covers weeks in which a rep has multiple meetings with the same company. It tells Claude to research the account once and share that research across the meetings. The meetings are then to be differentiated by their attendees and their objectives. If a rep meets one company on Tuesday and again on Thursday, for example, both entries draw on the same account research.